**Verifying the login email of an OIDC-based Claude setup in Entra**

An admin whose Claude Enterprise plan or Console organization uses SCIM provisioning with an OIDC login app needs to know whether the token's address agrees with what SCIM maps. For this check, Enterprise applications is the wrong area of Microsoft Entra ID. The place to look is App registrations → the Claude OIDC app → Token configuration, where the `email` optional claim can be compared with the SCIM attribute mapping. A missing `email` claim is a known issue, and adding it under Token configuration is the solution.